Two pieces make up a full member listing in Java against the Claude Admin API, the API for administering an Anthropic organization. First comes a parameter object, assembled step by step and finished with `.build()`. Second comes a loop over a pager that fetches later pages by itself:

```java
for (var user : client.beta().organization().users().list(params).autoPager()) { /* ... */ }
```

Here `params` is `UserListParams.builder().limit(10).build()`. The Java SDK supplies such Admin API builders under `com.anthropic.models.beta.organization.*`.